No exception, no log line, just a frozen process: a food-truck scheduling app's Python job has stopped in the middle of fetching Claude Managed Agents session events over raw HTTP. The developer points at his code, certain that it should have failed after a minute:

```python
requests.get(url, timeout=(5, 60))
```

That setting is not a wall-clock cap. The read timeout in `requests` applies per chunk and restarts every time a byte is received. Switching to `httpx.Timeout(120)` in `httpx` behaves the same way. Anything that trickles bytes can keep the call blocked indefinitely: heartbeats, a wedged chunked-encoding body or a misbehaving proxy.

The preferred fix is the SDK, where `client.beta.sessions.events.list()` and `client.beta.sessions.events.stream()` handle timeout and retry sanely. If he keeps the raw loop, he must track elapsed time with `time.monotonic()` and cancel any request that overruns.